The `account-research` skill in the sales plugin of Anthropic's knowledge-work-plugins repository produces a company overview, recent news, likely priorities and fit against the user's ICP (ideal customer profile). It also checks whether the company is already in the user's CRM. The plugin's README shows it responding to this example request:

```
Research Acme Corp before my call tomorrow
```